A data team lead at an online grocer maintains her company's Omni setup. A colleague tells her that Claude can now ask questions of their business data, and she is curious whether the connection has anything beyond queries and dashboards, such as tools for context files or usage figures.

She checks the listing for Omni Analytics, the Claude marketplace plugin that works through Omni's semantic model. The last five of its 24 tools are the ones that interest her. Two name context files: `listContextFiles` and `getContextFile`. Two more are list tools, `listSkills` and `listLlms`. The final entry is `queryUsageAnalytics`. Because the marketplace page shows tool names with no explanation attached, she notes these five exactly as spelled, and she can add the plugin from that page through "Add to Claude".